**I'm new to the Claude iPhone app. How do I actually create one of these custom widgets? I usually chat in incognito, if that matters.**

It does matter, because a widget can't be made in an incognito chat. Open a regular chat in Claude for iOS and ask in plain words, for example, "Make me a water tracker widget." If you'd rather not begin from a blank request, the Claude app has templates under Settings > Widgets. For the best result, pick the newest Opus or Sonnet model, since Claude makes its best widgets with those. Custom Home Screen widgets are a beta feature on the Pro, Max, and Ultra plans.